# Four user messages, one web fetch configuration

Take a study helper built with the Anthropic Python SDK. It gives `claude-opus-5-6` the web fetch tool, which retrieves webpages and PDFs during a Messages API request, and it allows five fetches per turn:

```python
import anthropic

client = anthropic.Anthropic()
response = client.messages.create(
    model="claude-opus-5-6",
    max_tokens=4096,
    messages=[{"role": "user", "content": "Explain https://example.com/article in simple terms."}],
    tools=[{"type": "web_fetch_20250910", "name": "web_fetch", "max_uses": 5}],
)
print(response)
```

The tool version goes in `type`, and `name` is `web_fetch`. What happens next depends on what the user writes.

| User message | Outcome |
|---|---|
| "Explain https://example.com/article in simple terms." | The URL identifies a page, so the model fetches it. |
| "Open the link from that earlier tool result." | A URL in a previous tool result also points at a specific page and can be fetched. |
| "Read that library's README and tell me how to install it." | The resource is named without a URL. The model can fetch it only if the web search tool is enabled too, so that it can locate the page first. The request above does not include web search. |
| "What are best practices for REST API design?" | The question is open-ended and references no page, so the model answers directly with no fetch. |

The dividing line is whether the request points at a particular page or document. General-knowledge questions stay on the no-fetch side even with the tool available.

If the helper should return citations for what it fetched, one optional field turns them on:

```python
tools=[{
    "type": "web_fetch_20250910",
    "name": "web_fetch",
    "max_uses": 5,
    "citations": {"enabled": True},
}]
```

These two settings belong to the Messages API. In Claude Managed Agents, web fetch is on by default in the agent toolset without `max_uses` or `citations`.